**Stopping a loop that is waiting to wake up**

Rafael has Claude Code check a slow deployment repeatedly. Once the deploy finished, he wanted the checks to end, but he was unsure how to call off the next one and resorted to closing the terminal. He also had trouble telling which activity came from the repeat checks.

He was using `/loop`, whose scheduled resumptions are called wakeups. Claude Code 2.1.113, released April 17, 2026, improved it in two ways. Pressing Esc began cancelling pending wakeups, and wakeups began displaying with this label for clarity:

```text
Claude resuming /loop wakeup
```

When the deployment is done, Rafael presses Esc to cancel the waiting wakeup and keeps his session open. When Claude starts working again unprompted, the label identifies the activity as a `/loop` wakeup.